Retention under the standard policy is what a developer accepts by using Skills on the Claude API. Skill data is kept on those terms, because the feature lies outside zero data retention (ZDR) eligibility. The feature concerned is Agent Skills through the API, which equips Claude with folders of instructions, scripts, and resources and runs them in the code execution tool's environment.